A marketing agency runs a copywriting agent on one server, and all jobs share a brand style guide that the agent remembers. A single job works fine. When a second job starts while the first is running, it is turned away.

Both jobs are Claude Managed Agents self-hosted sessions attaching the same memory store. The mount path under `/mnt/memory/` comes from the store's name, so the two sessions need an identical path. The SDK worker, `EnvironmentWorker` (Python, TypeScript or Go), refuses a work item when that path is occupied. One host therefore cannot mount a given store for two sessions simultaneously.

The remedy is a separate sandbox for each session. In the sandbox-per-session pattern, a poller stays on the host and launches a fresh container per claimed work item. The container's entrypoint calls `handle_item()` on an `EnvironmentWorker`, and the path conflict is avoided automatically.